**Matchers on Claude Code's tool events**

`PreToolUse`, `PostToolUse`, `PostToolUseFailure`, `PermissionRequest` and `PermissionDenied` are the five Claude Code hook events whose matcher filters on tool name. A matcher is the string that limits which occurrences of an event run a hook. Typical values for these events are `Bash`, `Edit|Write` and the pattern `mcp__.*`. A sixth event, `PreSkillShellCommand`, is filtered by the tool that runs the command, with the values `Bash` and `PowerShell`.